`OfType<TextBlock>()` is the filter at the end of the LINQ chain that extracts text from a succeeded Claude message batch result in the Anthropic C# SDK. Before it, `Select(b => b.Value)` takes the `Value` of each content block in `ok.Message.Content`. The filter then keeps only the `TextBlock` instances, and each one's `Text` property holds the text. The variable `ok` comes from `TryPickSucceeded`.

```csharp
if (item.Result.TryPickSucceeded(out var ok))
{
    foreach (var text in ok.Message.Content.Select(b => b.Value).OfType<TextBlock>())
    {
        Console.WriteLine(text.Text);
    }
}
```